Renters using a home repair helper on iPhone get quick wording suggestions for messages to their landlord, even in a basement with no signal. Now they want it to read a long appliance manual and look up current replacement parts online, and results are falling short.

Apple's on-device Foundation Models model suits the first job: it is fast, private and available offline, but sized for lightweight tasks. Larger context, frontier reasoning and server-side tools such as web search and code execution are the cues to escalate to Claude through Claude for Foundation Models, a beta Swift package for the OS 27 betas.

Both models run behind the same `LanguageModelSession` API, so switching means swapping the `model:` argument:

```swift
let model = ClaudeLanguageModel(name: .sonnet5, auth: auth)
let session = LanguageModelSession(model: model)
```

The app decides per session which model to pass.